Output of 3,352–6,835 tokens against 655–722 for the same prompt is a jump of about 5–10 times. Anthropic recorded it on Claude Opus 5.5 over three runs when moving up from the `xhigh` effort level, one of the Claude API's settings for token spending. The level responsible is `max`, the top of the scale, and its much higher cost means it belongs only on requests where measurement shows a gain.